Unwinding a bad bulk import into a CRM (customer relationship management system) takes hours, and a business owner cannot preview the import on their own. On those grounds, the output template of the lead-finder skill in Anthropic's Small Business plugin holds back any CRM write until the owner gives an explicit yes. Claude must first say how many companies and contacts will be added, what the tag is called, and that nothing existing gets modified. HubSpot is the CRM in the template's example.